To save her teammates some setup time, a backend engineer named Aiko plans to write the Claude API key directly into a settings file and commit it to the project's repository, so that anyone who clones the code can run the customer-support bot right away.

Anthropic advises against this shortcut: avoid keeping a Claude API key in version control, the system that tracks a project's code history. The recommended home for the key is somewhere secure, such as a secrets management system. If Aiko has already committed a key and suspects it may be compromised, she should revoke it immediately. In the Claude Console she opens platform.claude.com/settings/keys, clicks the three horizontal dots next to that key, and selects "Delete API key." She then clicks "Create key" for a replacement and keeps the new one out of the repository.